`fast-mode-2026-02-01` is the beta header that Claude Opus 5 needs for fast mode (`speed: "fast"`), which is a research preview on that model. Claude Fable 5.2 supports fast mode in Messages API requests on the Claude API without it, and requests that still include it keep working. Claude Mythos 5.2 likewise supports fast mode in Messages API requests with no header. Take `speed: "fast"` out in Claude Managed Agents, and take it out when the fast mode availability list omits the target model.